**Code review: a Python retry helper for Resumable Messages**

The helper below decides what a client does after a resuming request fails. It targets Resumable Messages, a beta feature of the Claude API enabled with the `resumption-2026-10-08` beta header. A resuming request continues an unfinished turn by sending a resumption token along with the turn's blocks.

```python
def next_step(status, body):
    if status == 429 or status >= 500:
        return "resend same token"
    code = body["error"]["details"]["error_code"]
    if code.startswith("resumption_"):
        return "resend same token"
    return "give up"
```

**Keep the first branch.** A 429 or 5xx failure is retried with the same token.

**Split the second branch.** The 400 codes need different fixes:

- Only some request fields may differ when a turn is resumed. `resumption_request_changed` means that a field, a beta header, the user profile or a block differs from what the token allows, or that `max_tokens` is too low. Correct the request, then send the same token.
- Tokens have a limited lifetime and a size limit. An expired token produces `resumption_token_unusable`, and resending it cannot help, so the client continues without a token. The same code appears when the request is outside the token's scope, and that case is fixed by sending it again from inside the scope.

**Add a path for having no token.** The helper assumes that a token always exists, but some responses stop without one. For an unfinished turn, the client can retry an earlier resuming request whose token has not expired, start the turn again, or ask Claude to continue in a new `user` message.

**Replace "give up".** A `thread_` code has its own thread error steps. For a response that nothing explains, log the request ID, because that is what support needs in a report.